Marisol runs a commercial cleaning company and wants to write to a building manager several times over a few weeks. She worries that an assistant will start emailing in her name before she has seen a word.

The outreach-composer skill in Anthropic's Small Business plugin (GitHub repository anthropics/knowledge-work-plugins) addresses this in its output template. The template tells Claude to present the whole outreach sequence, meaning the planned series of messages, for the owner's approval before anything queues.

The layout rests on an assumption about how owners read: "The owner reads message one closely and skims the rest." So Marisol gets the first message written out in full, a short table for the later ones, and a summary of what will be sent. The output ends by asking her, "Want changes, or should I queue it?"